**The `/usage-credits` command in Claude Code**

In Claude Code, `/usage-credits` is the command for usage credits. A user who remembers a feature called "extra usage" is thinking of the same thing under its previous name. Since usage credits is the current term, it is the one to type when searching the Claude Code docs, and `/usage-credits` is the command to remember.